A developer who wants people to sign up from a connector should learn the app and website flow first, because the connector procedure extends those same steps. Either entry point needs something that directs users to Claude and completes their sign-in. Creating an OAuth app in the Claude Console doesn't supply that part; you write it yourself. It's the sign-in code for Sign in with Claude, a beta service whose endpoints, parameters, and behavior can change during the beta.